The find-tasks skill is the search tool of Task Manager for GoHighLevel, a Claude marketplace plugin. It looks through GoHighLevel tasks that are open, overdue or done, and it can search by owner, customer, date or words. It also shows who has how much to do. Typical questions for it are which tasks are open or late and what a colleague is working on.